**A migration platform and a software catalog linked to a coding agent at Spotify**

Spotify has a migration platform and a software catalog, called Fleetshift and Backstage respectively, and it connected a background coding agent to both of them. That agent is Honk, which runs on the Agent SDK. The work of plugging it in was among the things Niklas Gustavsson shared in the Code with Claude session "Coding is no longer the constraint: scaling DevEx to teams and agents at Spotify."